A phase tracker for Claude Managed Agents (beta) dynamic workflows should survive four surprises: no declared phases at all, overlapping open phases, a start for a phase absent from `phases`, and a declared phase that stays unstarted. The orderly pattern seen today, a full list run sequentially with no repeats, is present behavior without an API guarantee. Keying phases by `name` risks collisions, so key them by `id`. To close the right phase when `workflow_run.phase_ended` arrives, ignore position and match on its `phase_started_id`.